**Required fields for a Claude Platform on AWS upstream in the Claude apps gateway? Can I skip the workspace ID?**

You can't skip it. An `anthropicAws` upstream has two required fields in `gateway.yaml`:

- `region` is the AWS region, written in lowercase letters, digits, and hyphens. From it, the gateway derives the endpoint `https://aws-external-anthropic.<region>.api.aws`.
- `workspace_id` is sent as a header on every request, because Claude Platform on AWS requires it.

The `base_url` field is optional and overrides the derived endpoint.

```yaml
upstreams:
  - provider: anthropicAws
    region: us-east-1
    workspace_id: wrkspc_...
    auth: {}
```

Gateway releases earlier than Claude Code v2.1.198 reject the `anthropicAws` provider at boot.